# Design note: what a "Revert run" button can promise

**Context.** Our tool runs a refactoring agent on the Claude Agent SDK, and users want one button that reverses a run. We will build it on file checkpointing, calling `rewind_files()` from Python (the TypeScript equivalent is `rewindFiles()`).

**Restore point.** We keep the UUID of the first user message in the session. Rewinding to it brings the tracked files back to their original state, which matches what the button says. If we later add a per-turn history, we can store multiple checkpoint UUIDs and offer intermediate states.

**Limit 1: the conversation stays.** A rewind changes files on disk and nothing else. History and context survive untouched, so the transcript continues to show the refactoring turns. The button label should refer to files and should not suggest that the chat resets.

**Limit 2: shell edits.** A rewind doesn't reverse what a Bash command such as `sed -i` did to a file, unless Write, Edit, or a similar tool had modified that file in the main conversation. A run that leans on shell commands may be only partly reversed, and the confirmation dialog will say so.

**Limit 3: delegated edits.** Checkpointing doesn't track what subagents edit. It does track edits from a skill with `context: fork` when that skill runs in the foreground.

**Decision.** Edits that must be reversible go through Write or Edit, either in the main conversation or in a foreground `context: fork` skill. Subagents get work whose file changes we don't need to undo.